After a reorganization, a publishing house's editors keep asking where their Claude artifacts went, and the workspace admin wants a history of who shuffled what. The Compliance API provides it: the feed at `GET /v1/compliance/activities` records a `claude_artifact_moved` activity when an artifact goes into a folder, out of one, or from one folder to another. It is recorded whether the owner or another person made the move, and whether or not any folder involved is shared.

```
GET /v1/compliance/activities?activity_types[]=claude_artifact_moved
```

The history has a gap she should allow for. If an artifact leaves its folder as a side effect of some other event, for example its own deletion or an account's erasure, that departure might not appear as a move. A missing `claude_artifact_moved` entry therefore does not prove the artifact is still in place.